**Reasons to stay off Zoom's GraphQL beta**

More than 600 Zoom endpoints exist, and the beta GraphQL API does not cover them all, so a project that needs the full set has to look elsewhere. The same holds where production stability is critical, where HTTP caching is a requirement, where the application is simple CRUD (create, read, update, delete), or where the developers do not know GraphQL. In all five situations, the GraphQL reference of the partner-built Zoom plugin (anthropics/knowledge-work-plugins) recommends the Zoom REST API.